# `reply` and `chat_messages` compared: the tools of the Claude Code iMessage plugin

The iMessage plugin for Claude Code exposes two tools to the assistant. One writes to a conversation and the other reads conversations back.

| | `reply` | `chat_messages` |
| --- | --- | --- |
| Purpose | Send to a chat | Fetch recent history as conversation threads |
| Chat identifier | `chat_id` | `chat_guid`, which may be omitted |
| Other inputs | `text`, plus optional `files` as absolute paths | Default of 100 messages per chat |
| Underlying route | AppleScript to Messages.app | Direct read of `chat.db` |

**Sending with `reply`.** The tool takes a `chat_id` and the `text` to send, and it chunks the text automatically. Anything listed in `files` goes out as separate messages after the text.

**Reading with `chat_messages`.** Each thread in the result carries a **DM** or **Group** label and its participant list, followed by timestamped messages in oldest-first order. Leaving out `chat_guid` returns every allowlisted chat at once, while supplying one focuses on that single chat. The plugin runs SQLite queries directly against `~/Library/Messages/chat.db`, the Messages database on the Mac, so history and search cover the full record and not merely what arrived since the server started.

**File paths in both directions.** Absolute paths serve inbound images too. Because `chat.db` stores absolute filesystem paths for attachments, the plugin surfaces every image in an incoming message as a local path that the assistant can `Read`, under the names `image_path`, `image_path_2` and so on.